Checking a record of Anthropic staff access without depending on Anthropic's serving systems calls for something the customer can verify on its own. Claude Platform supplies an append-only, signed record for that purpose, which makes the events tamper-evident. Timing matters, because the commitment applies to events recorded after the organization's log exists. This record is the transparency log (beta), and the events committed to it come from Access Transparency.